Anthropic's status page lives at status.anthropic.com. Its place in Claude API error handling comes after retries: a 500 Internal Server Error (`api_error`) is first retried with exponential backoff, and if the 500s are persistent, the status page is the next thing to check. A 500 results from a temporary Anthropic service issue or a bug in API processing.